**Q: I've been put in charge of rolling out Claude Code to our engineers. Does Anthropic offer any ready-made messaging, and what's in it?**

Yes. The Claude Help Center has a Claude Code communications kit, organized in three parts in the order you'll need them.

- **Part 1** is the launch announcement: one primary message in email and Slack formats, with swap-in variants for an executive-sponsored send and for pilot groups.
- **Part 2** is a "tips and tricks" drip campaign, meaning a series of messages sent out over time. It has twenty messages packaged as ready-to-paste Slack or Teams posts.
- **Part 3** is a quick-reference FAQ for the questions you'll be asked most, plus a link directory.

All of it is draft copy, so rewrite each message in your organization's voice before sending.